**Doesn't every kind of compaction break preserved thinking?**

*I figured shrinking context always changes history, so Claude's earlier reasoning is lost regardless.*

It depends on where the compaction happens. Preserved thinking, on models such as Claude Fable 5.2, checks each `thinking` block against the conversation as you sent it to the Claude API. Client-side compaction rewrites earlier turns, so it loses reasoning after the edit point or fails the request.

The API's own threshold compaction and context editing never count as edits. On-demand compaction, which uses the beta `compact-2026-09-04`, is also among the server-side compaction and context-management shapes that the check honours. Keep-tail or background compaction without that beta has no natural append-only form.